**A conversation at the whiteboard: "Where did my answer go?"**

Priya had just made her first call to Claude's Message Batches API from Python and walked over to Tomas with her laptop.

"I called `client.messages.batches.create(requests=[...])` and printed what came back," she said. "There's no text from the model anywhere."

"There won't be," Tomas said. "That call returns a batch object. The two fields you want are `id` and `processing_status`. The status tells you where the job stands, and the ID is what you hand to the other two calls."

"Which calls?"

He wrote three lines on the board:

```python
message_batch = client.messages.batches.create(requests=requests)
batch = client.messages.batches.retrieve(message_batch.id)
results = client.messages.batches.results(message_batch.id)
```

"Submit, poll, read. You repeat the middle line until processing has ended, and only then iterate over the results."

Priya asked why anyone would accept the extra steps. Tomas pointed at her project, a nightly job that labels podcast transcripts. "Nobody is waiting on those labels. Batches run Messages API requests asynchronously, and all token usage is billed at half the standard price. Most finish inside 1 hour, but schedule around the 24-hour maximum."

"Do I need a special client?"

"No. You create one with `anthropic.Anthropic()` from the Anthropic Python SDK, and everything for batches sits under `client.messages.batches`. In REST terms, the endpoint is `POST /v1/messages/batches`."